**Q: I built a Claude Code mod, a skill, and an MCP server that belong together. Do I have to publish three separate plugins?**

One plugin is enough. A Claude Code plugin can hold mods, settings hooks, skills, and MCP servers all at once, so your mod (JavaScript or TypeScript handlers that run in Claude Code's process) can ship beside the skill's `SKILL.md` instructions and the MCP server that gives Claude its tools.

The parts don't always stop together. If a user's `disableAllHooks` setting or an organization's `allowManagedModsOnly` option stops the mod, the plugin stays installed and its skills, commands, agents, and MCP servers load. Note that `disableAllHooks` also stops the user's settings hooks.